Olivia, a genealogy hobbyist, pays for Claude Max annually. She intends to leave her developer allowance untouched for six months and then spend one large lump on summarizing family letters with a script.

The monthly API credits for Max, Ultra, and Team plans can't be saved up that way. They don't roll over: unused credits expire at the end of each billing cycle. After six idle months on Max she wouldn't have $600 waiting.

The credits refresh each billing cycle, with new ones arriving shortly after the plan payment goes through. On annual plans like Olivia's, credits arrive monthly rather than as one yearly sum. She gets more from them by splitting the letters into monthly portions and checking the expiry date on the Billing page of the Claude Console.